**My background job finishes right as Claude returns `pause_turn` with an MCP connector call pending. Sending the output immediately saves a round trip, so why not do it?**

Because Claude might misread it. The Messages API will accept a late result (output delivered afterward for an earlier async call) alongside a paused response, so no error warns you. With a server tool or MCP connector call still unfinished, though, Claude might treat your result as text inside the other tool's output, tell the user about it, and wait. The safe sequence has two steps. First send the paused response back with no `user` message after it. Then deliver the late result after the next response that isn't paused, which may take more than one round if Claude pauses again.